A research supervisor wonders whether readers of a machine-written company report will be told how it was made. The report template in the earnings-preview-beta skill of the S&P Global plugin (anthropics/financial-services) includes a visible notice reading "Analysis is AI-generated — please confirm all outputs". It appears twice: at the very top of the first page, above the cover header, and again at the top of the appendix, above the heading "Appendix: Data Sources & Calculations". Both use the same markup:

```html
<div class="ai-disclaimer">Analysis is AI-generated — please confirm all outputs</div>
```

The `.ai-disclaimer` style gives the banner a pale yellow background (`#fff3cd`), an amber border (`#ffc107`) and centered text. The notice matches the plugin's own warning that generated outputs and data are not guaranteed to be correct and should always be verified.